Anyone who wants a saved copy of the answers they gave when applying for adjusted cyber safeguards on Claude can get one as a PDF, and the download includes the terms as well as the application. The place to find it is the program page in Anthropic's Verification Portal (portal.anthropic.com/programs), which serves the Cyber Verification Program, known as CVP.